A crime fiction publisher has Claude write back-cover blurbs. Its live tool includes a setting that lets the server handle a refused request with a fallback. When the developer reuses the same request body to process the whole backlist in bulk, a validation error appears.

The setting is the `fallbacks` parameter, which configures server-side fallback. The bulk job runs on the Message Batches API, the Claude Platform feature that processes many Messages API requests asynchronously. Server-side fallback doesn't apply to batches, so including `fallbacks` in a batch request returns a validation error.

The developer removes `fallbacks` from every request in the Message Batch. Any blurb requests that are refused have to be retried by other means, so the publisher's pipeline needs its own step for dealing with them once the results are retrieved.